**A deeper review before a risky merge**

Nadia is the only developer at a small startup, and she has rewritten the payment retry logic with nobody around to double-check it. Claude Code offers a deep, multi-agent code review that runs in a cloud sandbox. The preferred way to start it is:

```
/code-review ultra
```

`/ultrareview [PR or branch]` is an alias for the same review. Passing a PR reference reviews that pull request. Passing a base branch or commit changes the comparison base, which helps when Nadia's work should be measured against a release branch.

Cost is worth knowing in advance. Pro, Max and Ultra plans include 3 free runs, after which the review requires usage credits.